**Sending Claude Code traffic through an agency-managed proxy**

An agency that runs its own web proxy, such as `http://proxy.example.corp:8080`, can make Claude Code use it from any location, overriding whatever other proxy configuration a device has. In Claude for Government, where Claude Code is in early access, this takes six entries in the `env` block of the device's managed settings (the system-level settings administrators deploy). The proxy address goes in `HTTPS_PROXY`, `https_proxy`, `HTTP_PROXY` and `http_proxy`. The hosts that skip the proxy, with `localhost`, `127.0.0.1`, and `::1` retained, go in `NO_PROXY` and `no_proxy`.